Ravi builds front-end components in Cursor and runs Claude Code in the editor's built-in terminal panel. Some characters show up as empty boxes, others smear across the line, and a few are simply the wrong symbols. He has been changing fonts without any luck.

In the integrated terminal of VS Code, Cursor, or Devin Desktop, the likely cause of boxes, smears, or wrong glyphs is the terminal's GPU renderer. Claude Code has a command for this. Inside Claude Code, Ravi runs:

```
/terminal-setup
```

The command sets `terminal.integrated.gpuAcceleration` to `"off"`, and it writes other terminal settings as well. If he prefers to make the change himself, he can set `terminal.integrated.gpuAcceleration` to `"off"` manually in his editor settings and then reload the window.